**Q: Experienced with AWS, less so with Anthropic's TypeScript Bedrock client. When did it get backoff on retries, a base URL from the environment, and decent edge support?**

Each came in a different release of `@anthropic-ai/bedrock-sdk`. Version 0.3.0 (2023-10-25) adjusted the client's retry behavior to exponential backoff. Version 0.6.0 (2023-12-06) added support for reading the base URL from an environment variable. Edge runtime support was improved much later, in version 0.23.0 (2025-07-21). The first two changes date from the package's first months in 2023, so the edge runtime improvement in 0.23.0 is the most recent of the three and the one an older installation is most likely to predate.